**Risk Assessment and Assumption Analysis: the five mitigation strategies**

Risk Assessment and Assumption Analysis is Skill 2 of the scientific-problem-selection skill in Anthropic's Bio-Research plugin. It scores each assumption behind a research project from 1 (very likely to hold) to 5 (very unlikely) and treats levels 4 and 5 as high risk. For those assumptions it offers five mitigation strategies:

1. Move high-risk tests earlier.
2. Test multiple candidates.
3. Reframe the question.
4. Change the biological system.
5. Add complementary approaches.